**The cost of stopping a busy session to reconfigure it**

Reconfiguring the tools of a busy Claude Managed Agents (beta) session means stopping it first, and stopping has a price when async tools are involved. Such a session may report `running` even though the agent is doing nothing except waiting, and interrupting it ends the work that the agent was waiting on. When that loss is acceptable, the route to the required `idle` status is a `user.interrupt` event, sent by itself and followed by a wait for the status to change.